**Whether a new Plugin version goes live when stored**

For an unpinned Plugin, storing a new version normally makes it the one that claude.ai serves to members. Pinning the served version is possible in two places: the Update Plugin endpoint of the Plugins API, and claude.ai itself. A Claude Enterprise organization can tell which state a Plugin is in from its `BetaPlugin` object, where `served_version_pinned` reads false before any pin and true after the served version has been pinned.